**Why review files expire from your bucket**

Files under `transcripts/`, `review-cases/`, `review-summaries/`, `review-notices/`, and `review-responses/` don't stay in a customer-owned bucket indefinitely. That includes the responses your own team writes, along with the Transcripts and Safety Case files from Anthropic. Every kind has a number of days set for it and expires once that period passes. On Claude Platform, in the Enterprise Frontier Safeguards (EFS) beta, the mechanism behind this expiry is the setup file's lifecycle rules.